An administrator who adds the wrong application, scopes it to the wrong group, or picks read-only where read-write turns out to be needed is not locked in. Claude Enterprise allows each of those choices to be revised afterward in organization settings, although taking access away needs care since members may have built workflows on it. All three belong to the organization's connector settings, which govern the applications Claude can reach and which are freely reversible.